`client.Messages.New` sends a Claude request in the Anthropic Go SDK, including a bearer-token request to Amazon Bedrock's `bedrock-runtime` endpoint. It takes a context and `anthropic.MessageNewParams`, and the reply text is `message.Content[0].Text`. Claude Opus 4.6 doesn't support API version `2026-10-21` on Bedrock, so use the last major SDK version before it.

```go
package main

import (
	"context"
	"fmt"

	"github.com/anthropics/anthropic-sdk-go"
	"github.com/anthropics/anthropic-sdk-go/bedrock"
	"github.com/aws/aws-sdk-go-v2/aws"
)

func main() {
	cfg := aws.Config{
		Region:                  "us-west-2",
		BearerAuthTokenProvider: bedrock.NewStaticBearerTokenProvider("your-bearer-token"),
	}
	client := anthropic.NewClient(bedrock.WithConfig(cfg))

	message, err := client.Messages.New(context.TODO(), anthropic.MessageNewParams{
		Model:     "us.anthropic.claude-opus-4-6-v1",
		MaxTokens: 1024,
		Messages: []anthropic.MessageParam{
			anthropic.NewUserMessage(anthropic.NewTextBlock("Hello!")),
		},
	})
	if err != nil {
		panic(err)
	}
	fmt.Println(message.Content[0].Text)
}
```